**How long the gateway waits for a response to begin**

Up to one hour can pass before the Claude apps gateway stops waiting for a response to start from a non-Anthropic provider such as Amazon Bedrock. For an upstream with `provider: anthropic`, the default wait is 120 seconds. You can cut the hour for streaming requests if the gateway runs v2.1.295 or later, but non-streaming model requests to those other providers stay at up to one hour. The setting behind both the Anthropic wait and the streaming reduction is `timeouts.upstream_ttfb_ms`.